**Q: Quick check: the final step in the Zoom plugin's Android guidance is monitoring, right? Monitoring of what?**

Yes, and the guide's word for it is observability. The Meeting SDK Android Guide, part of the partner-built Zoom plugin for Claude in the GitHub repository anthropics/knowledge-work-plugins, ends its five-step practical guidance with this line: "Add observability for meeting status and SDK callback failures." Two things are named there. One is the status of the meeting, and the other is failures in callbacks from the Zoom Meeting SDK. This fifth step follows initializing and authenticating the SDK, getting a first join in the default UI, adding feature flags/settings and error handling, and moving to custom UI where UX control is required.